**A permission question from a command that was exempt**

Henrik administers developer machines. He turned on Claude Code's sandbox and, in the settings, excluded one build command from it. On a laptop where the sandbox is enabled but cannot run, a developer reports that this exempt command now asks before writing to certain folders.

This is intended behavior from Claude Code 2.1.309 (October 22, 2026). That release changed commands that the settings exclude from the sandbox: while the sandbox is enabled but cannot run, they ask before writing to the sandbox's write-list paths. In the same situation the unsandboxed fallback is refused. Both conditions matter, since the change concerns a sandbox that is switched on and is also unable to run. Henrik tells the developer to expect the prompt and starts looking into why the sandbox fails on that laptop.